In one household, a nurse carries an iPhone, her husband uses an Android phone, and their adult son prefers to do everything on a desktop computer without installing anything. Each has a paid Claude subscription, and they want to know where Anthropic's new proactive agent can be opened.

Claude Duet covers all three cases. Anthropic's changelog entry of October 21, 2026, which announced the research preview, says it can be used on claude.ai or as a standalone app on iOS and Android. The nurse would use the iOS app, her husband the Android app, and their son claude.ai. The phone version is described as standalone, meaning an app of its own. Whichever route they choose, the preview is for Pro, Max, and Ultra plans, and access is by waitlist, starting in the US.